To find out how a Jira Cloud board maps its columns, which field it uses for estimation, and what swimlanes and filter it has, a client calls `GET /rest/agile/1.0/board/{id}/configuration`. To find the board's active, future or closed sprints, it passes `state` to `GET /rest/agile/1.0/board/{id}/sprint`. Boards themselves are found by `projectKeyOrId`, `name` or `type` (`scrum`, `kanban`, `simple`) through `GET /rest/agile/1.0/board`. Anthropic's claude-tag-plugins repository lists all three in the jira-api skill's reference.

```
GET /rest/agile/1.0/board?type=kanban
GET /rest/agile/1.0/board/{id}/sprint?state=future
```